What does a company risk by leaving its software stack as it is? One answer holds that the ongoing expense of maintaining technical debt is only part of the price, and that declining to re-architect fundamentally threatens the company's competitive advantage. Anthropic makes this argument in its Code Modernization Playbook, in the first chapter, which carries the title "Modernize – or get left behind."